**Letting Claude see the video it made**

A Claude agent that creates videos needs a way to look at its output and judge it against what was asked for. Still images taken at regular intervals provide that view. Developers can request both the images and the comparison in the system prompt:

```
Use FFmpeg to extract screenshots from the video at regular intervals to visually inspect the output
Compare the generated content against the original requirements
```

The tool that extracts the screenshots is FFmpeg.